`user.tool_confirmation` and `user.custom_tool_result` are the events a client sends to answer a subagent's request that was cross-posted to the primary thread of a Claude Managed Agents (beta) multiagent session. The first carries `tool_use_id`, and the second carries `custom_tool_use_id`. The server routes the reply by that ID, so the client does not send `session_thread_id` back. In the Python SDK, an approval for a tool-use `event` looks like this:

```python
confirmation = {
    "type": "user.tool_confirmation",
    "tool_use_id": event.id,
    "result": "allow",
}
client.beta.sessions.events.send(session.id, events=[confirmation])
```